When an inquiry is urgent, such as a fictional commercial floor of 40,000 sq ft with no cooling that needs same-day service, the business owner has to hear about it at once. The note that alerts them ends with one instruction, for instance to call the lead now, and is neither a summary nor a menu of choices. The prospect's reply keeps the structure used for Qualified leads but asks more directly. Anthropic's Small Business plugin handles these cases in the Hot bucket of its speed-to-lead skill.